Reading a Zoom Room's profile, editing that profile and removing the room are three tasks served by a single Zoom API path. Fetching the profile is the `getZRProfile` operation, sent as `GET`. Editing it is `updateRoomProfile`, sent as `PATCH`. Removing the room is `deleteAZoomRoom`, sent as `DELETE`. The partner-built Zoom plugin in anthropics/knowledge-work-plugins lists all three in its Zoom Rooms reference under the path template `/rooms/{roomId}`.

```
GET    https://api.zoom.us/v2/rooms/{roomId}
PATCH  https://api.zoom.us/v2/rooms/{roomId}
DELETE https://api.zoom.us/v2/rooms/{roomId}
```